**Plan mode in Claude Code**

Plan mode (`plan`) is the Claude Code permission mode that tells Claude to research and propose changes before it starts the work. In this mode, Claude reads files, explores by running shell commands, and writes a plan. Edits made through Claude's file tools are usually blocked until you approve either the edit or the plan. That block doesn't guarantee untouched files, because a shell command that runs during planning can change them.